Executive Summary and Data Note are the two unnumbered sections at the top of the client review prep doc that the pre-meeting skill of Anthropic's Claude for Financial Advisors plugin builds. The first is a brief read for the advisor before the meeting, and the second records provenance for everything below it. The drift analysis produced by the plugin's /portfolio-rebalance-review skill opens with this same pair.